**`<claude-code-hint />` requires a local, attended session**

The `<claude-code-hint />` tag, which a CLI writes to recommend an official-marketplace plugin, results in a prompt only when the Claude Code session is local and attended. The workspace must be local rather than on a cloud or remote machine, and the session can't be running unattended. For example, a session started with `--cloud`, a session serving Remote Control, and an agent-team teammate never prompt.